**Registration endpoint** depends on the kind of OAuth client used with **Tunnel OAuth configuration**, the Claude Enterprise setting that stores OAuth URLs on an MCP tunnel connector. Dynamic client registration requires the field, with a value such as `https://auth.abc123.tunnel.anthropic.com/oauth/register`, and it limits **Requested scopes** to the scopes that Claude registers. With your own OAuth client, the field must be blank, and the Owner enters the client ID when adding the connector.